Showing Claude a photo that was uploaded earlier takes only its ID, with no second upload. After `client.files.upload` has returned `image_file`, a Python program builds the user turn from two blocks, the question and a pointer to the stored picture:

```python
content = [
    {"type": "text", "text": "What's in this image?"},
    {"type": "image", "source": {"type": "file", "file_id": image_file.id}},
]

response = client.messages.create(
    model="claude-opus-5-6",
    max_tokens=16000,
    messages=[{"role": "user", "content": content}],
)
```

Content used this way is billed as input tokens, and a message that references an expired file fails. The pointer is an `image` block with a Claude Files API `file_id` in its `source`.